**Briefing: two ways to get a SMART on FHIR access token**

The smart-auth.md reference in the fhir-developer skill of Anthropic's experimental Claude for Healthcare plugin lays out two flows, one with a user and one without.

*Server configuration.* SMART servers must answer `GET /.well-known/smart-configuration` with JSON listing `authorization_endpoint`, `token_endpoint`, `token_endpoint_auth_methods_supported` (for example `client_secret_basic`, `private_key_jwt`), `scopes_supported` and `capabilities` (for example `launch-ehr`, `launch-standalone`, `client-public`, `client-confidential-symmetric`, `permission-v2`, `sso-openid-connect`).

*EHR launch.* The EHR sends the app `iss` and `launch` in a redirect, and the app reads the FHIR server's configuration. It forwards the user to the authorization endpoint with `response_type=code`, `client_id`, `redirect_uri`, `scope`, `state`, `launch` and `aud`, set to the FHIR server URL. Once the user has authenticated and authorized, `code` and `state` come back by redirect, and the app trades the code:

```
POST https://auth.hospital.org/token
Content-Type: application/x-www-form-urlencoded

grant_type=authorization_code&
code=auth_code_here&
redirect_uri=https://app.example.com/callback&
client_id=my-app
```

The reply holds `access_token`, `token_type` (Bearer), `expires_in`, `scope` and context such as `patient` and `encounter`.

*Backend Services.* Automated systems involve no user. The client creates a JWT assertion; in the reference's Python example, `iss` and `sub` are the client ID, `aud` is the token endpoint, `exp` is now + 300 seconds, `jti` is a UUID, and RS384 signing uses the private key. It POSTs `grant_type=client_credentials`, a scope such as `system/*.rs`, `client_assertion_type=urn:ietf:params:oauth:client-assertion-type:jwt-bearer` and `client_assertion` to the token endpoint, then presents the resulting token as `Authorization: Bearer <token>` on FHIR requests.

Note that `aud` differs between the flows: it is the FHIR server in the authorization redirect and the token endpoint in the JWT.